**Q: I'm in bar prep. What kind of questions do I get from `/law-student:session` if I don't pick a mode, and how will I know whether a question follows my state's rule?**

For bar prep subjects, the `session` skill in the claude-for-legal law-student plugin defaults to the `--mbe` flag. In that mode it loads another skill, `bar-prep-questions`, and runs the N MBE-style questions that you asked for. It applies the "Jurisdiction handling" section of `bar-prep-questions`, and it marks every question with one of two labels: `[UBE/majority]` or `[state-specific]`. The label on each question is how you tell the two kinds apart. You can also pass the flag explicitly:

```
/law-student:session Evidence 10 --mbe
```